Usage without any accompanying spend is what an Organization Owner will find for one category of seat when reviewing figures in Claude for Government. According to the Dec 17, 2026 entry in the Claude changelog, this applies within the beta Breakdown tab, the view that otherwise splits usage and estimated spend by member, product, and model. The seats that carry usage but no spend are Anthropic-managed seats.